Porting a custom driver for Claude's browser toolset (beta) from the Python SDK to the TypeScript SDK moves the required state report to a new place. In Python, the report is a method named `_browser_state(self, context)` on your `BetaAbstractBrowserToolset20260801` subclass. The TypeScript version is a function that the constructor passes to the base class under the key `browserState`. Here `backend` is your own browser automation wrapper.

```typescript
super({
  ...options,
  browserState: () => ({
    tabs: backend.tabs().map((tab) => ({
      tab_id: tab.id,
      title: tab.title,
      url: tab.url,
      active: tab.id === backend.active
    })),
    state_changes: backend.drainChanges()
  })
});
```